A cron job that Kwame wrote polls Anthropic's API on a timer to spot changes in his organization. He would prefer to be notified when something happens.

Webhooks, which deliver events to an endpoint, fit this need, and the Anthropic Python SDK added them for organizations in stages:

- Version 1.17.0 (2026-10-20) added organization webhook endpoints and user profile enforcement events.
- Version 2.7.0 (2026-11-09) added the `user_profile.program_status_updated` webhook event, and accepted it on organization webhook endpoints.
- Version 2.10.0 (2026-11-17) added events for external key failure and recovery.
- Version 2.13.0 (2026-11-23) added events for external storage failure and recovery.

Kwame should choose his minimum SDK version by the newest event that he needs. Version 2.13.0 or later includes every item on this list.